**I wrote my Claude Tag channel resource with Slack IDs and copied the pattern for the workspace resource. A reviewer flagged it. Why would they differ?**

They identify their targets in different ways in the Anthropic Terraform provider (the Claude Tag API is a beta for Claude Enterprise organizations):

- `anthropic_beta_claude_tag_slack_channel` handles a channel's setup, settings and removal. Its `slack` argument takes Slack's own workspace and channel IDs.
- `anthropic_beta_claude_tag_slack_workspace` handles a Slack workspace's settings. Its `id` argument takes the Claude Tag ID, which starts with `slws_`.

If Slack's IDs are all you have, look the Claude Tag ID up. The data sources for one channel and for one workspace accept `find_one_by`, which finds the `slch_` (channel) or `slws_` (workspace) ID from Slack's IDs.